A coordinate-space mismatch is, according to Anthropic, the primary cause of click inaccuracy at high resolutions in Claude computer use. It arises when the coordinate space the developer specified differs from the image the model perceives, so predicted clicks land on a different display scale. Anthropic's May 13, 2026 guide, covering the Claude 4.6 family and Claude Opus 4.7, reports consistently observing significant accuracy degradation when images exceed the API limits. It says always downscaling screenshots to fit those limits is worth more than almost any other optimization.